# Decision guide: observe, rewrite or answer an event in a Claude Code mod

A hook in a Claude Code mod is a handler placed between an event and Claude Code's response to it. It can watch the event, change it, or handle it outright, and the choice comes down to how it uses `next`, the argument that calls the following handler.

| Goal | What the hook does |
|---|---|
| React once the event has been handled | Awaits `next(e)`, works, returns the result |
| Change what Claude Code acts on | Calls `next` with a modified copy of the event |
| Handle the event without Claude Code | Returns a result and never calls `next` |

**Pick observation afterward** when the outcome should stay the same. Claude sees an identical result here, since the hook returns what `next(e)` resolved to.

```javascript
on('tool.call', async ($, e, next) => {
  const result = await next(e)
  $.ui.log(e.tool + ' finished')
  return result
})
```

**Pick rewriting** when the event should go ahead in altered form. For a prompt typed as plain text, later handlers and Claude get the trimmed version.

```javascript
on('prompt.submit', async ($, e, next) => {
  return next({ ...e, text: e.text.trim() })
})
```

**Pick answering** when nothing further should happen. Skipping `next` short-circuits the chain, so neither later mods nor Claude Code's own behavior run.

```javascript
on('tool.call', { tool: 'Bash' }, async () => {
  return { deny: 'Bash is turned off in this project. Use the file tools.' }
})
```

When Claude calls the Bash tool, the command is not executed and Claude reads the `deny` text. Every event has its own result shape, which the type declarations list, so look up the shape before answering a different event.